Starting a new Remote Control session under the current login clears two different Claude Code messages. Remote Control connects a local Claude Code session to a phone, tablet or browser, and the `/remote-control` command typed in that session is what creates the new connection. The first message it resolves is `Previous session is unavailable — run /remote-control to start a new one`. The second, which is handled the same way, is `Remote Control could not verify the signed-in account — run /remote-control to reconnect`.